`Could not load AWS credentials` is a message that Claude Code can show to a developer signed in to an organization managed in the Enterprise Admin Console. It means the developer has no working credentials for the organization's cloud provider. The same message exists for Google Cloud and for Azure, with the same meaning for those providers.